Saving only the text of Claude's reply loses the `tool_use` blocks, the parts of a response that hold its tool calls, when you run the agent loop by hand on the Claude Messages API. Say Claude calls `get_weather` and `search_database` in one turn: both calls must stay in the history, and each `tool_result` must identify its own call. Add the whole `response.content` to `messages` on every continuing turn, and give each result the matching `tool_use_id`.